A home insurance company has a backlog of rural properties waiting for someone to drive out and judge their wildfire exposure. Gareth, who runs underwriting operations, has far more addresses than inspectors, but he does have satellite pictures of the properties.

Claude's vision capabilities, reached through the Claude API, can automate these fire risk assessments from satellite imagery instead of sending inspectors to every property. Gareth's system sends each satellite picture as an image block with instructions in a text block, and Claude analyzes it to identify three things: dense, close-packed trees near the residence, difficult access routes for emergency services, and branches overhanging the residence. Claude returns its findings as text. The instructions deserve care, since a short request like "provide a fire risk score" gives less accurate and less useful assessments than a prompt that breaks the analysis into specific steps.